**Q: I searched our Compliance API results for "achievements" to see the artifact Achievements setting being toggled and got nothing. What's it called? Same question for artifact recommendations.**

Achievements is logged under the name `artifact_badges_enabled`. That type records a change to the Achievements setting, which shows members achievements and rankings for the artifacts shared across the Claude organization.

Recommendations have their own type, `artifact_personalized_recommendations_enabled`, which records a change to the setting that recommends artifacts shared across the organization to each member.

Look for both in the `updates` array of `ClaudeOrganizationSettingsUpdated` activities returned by `GET /v1/compliance/activities`. Each entry has optional `previous_value` and `current_value` fields that hold a boolean or null.